A university's library system runs on Java, and a developer is adding catalog summaries with Claude Opus 4.6 on Amazon Bedrock. He has put one Anthropic dependency in the build file and can't find the Bedrock pieces he expected.

The Anthropic Java SDK needs two artifacts for the `bedrock-runtime` endpoint: `com.anthropic:anthropic-java` and `com.anthropic:anthropic-java-bedrock`. Both stay on version 2.x, the last major version before API version `2026-10-21`, which Claude models numbered 4.6 or lower don't support on Bedrock. In Gradle the range is `2.+`:

```groovy
implementation("com.anthropic:anthropic-java:2.+")
implementation("com.anthropic:anthropic-java-bedrock:2.+")
```

Maven expresses the same range as `[2.0.0,3.0.0)`:

```xml
<dependency>
    <groupId>com.anthropic</groupId>
    <artifactId>anthropic-java</artifactId>
    <version>[2.0.0,3.0.0)</version>
</dependency>
<dependency>
    <groupId>com.anthropic</groupId>
    <artifactId>anthropic-java-bedrock</artifactId>
    <version>[2.0.0,3.0.0)</version>
</dependency>
```